The contractual window for notifying a customer is often 24–48 hours, and the claude-for-manufacturing plugin's nonconformance report (NCR) contract rates missing it as worse than the defect itself. The draft notification therefore follows directly from containment instead of depending on someone's memory while the clock runs. The deadline is stored in `notification_deadline`. Whenever parts have reached a customer (`escape_occurred`) or plausibly may have (`escape_possible`), the NCR must also fill in `notification_drafted`.